**I'm pretty new to building on the Claude API, and my app feels sluggish to users. Does Claude Code have anything that helps track down the slow parts?**

It does, as of version 2.1.319, which added this command:

```
/claude-api latency-optimize
```

The command does two jobs. First, it finds the places where your Claude API code makes people wait. Second, it tries faster settings and tests them against your eval, meaning the evaluation you use to judge your app's output. The faster settings are therefore measured against your own eval, so you will want one ready before running `/claude-api latency-optimize` in Claude Code.